# Questions and Answers: How policy-monitor Handles Conflicts

These answers concern direct query mode of the policy-monitor skill, in which a user describes a proposed practice and Claude compares it with the current privacy policy. The skill belongs to the privacy-legal plugin in anthropics/claude-for-legal.

**What does the comparison start from?**
It starts from the user's description. The skill instructs Claude to pull out the data being collected or processed, the purpose, the vendors, partners or third parties involved, the data subjects, any automated decision-making, and any new disclosure that data subjects must receive.

**Where can a conflict show up?**
A conflict can appear in any of six checks: data categories, purposes, third parties / subprocessors, retention, user rights, and disclosure / notice. For each one, the diff sets what the policy says beside the proposed practice and gives a verdict of Covered (green), Gap (yellow) or Conflict (red).

**Does the policy or the practice give way?**
The output says which one needs to change and explains why. According to the skill, the usual outcomes are that the practice adjusts to match the policy or that the policy is updated to a defensible new position.

**What limits apply to new wording?**
The skill's quality standards rule out commitments the team can't keep. As its example, "we will never share location data" should not be drafted when the architecture sends that data to an analytics vendor.

**Can a fix be larger than one sentence?**
It can. The same standards say suggested language should flag where a broader change in policy position might be needed, not just a sentence addition. A human reviews and approves every change, since the skill does not update the policy itself.